**`ANTHROPIC_IDENTITY_TOKEN_FILE` and the volume behind it**

`ANTHROPIC_IDENTITY_TOKEN_FILE` exposes the path of an EKS pod's identity token for Claude API Workload Identity Federation: `/var/run/secrets/anthropic.com/token`. The file exists because the Pod spec sets `serviceAccountName`, declares a `projected` volume with a `serviceAccountToken` source for the Anthropic audience, and mounts that volume read-only at `/var/run/secrets/anthropic.com`. The relevant part of the spec follows.

```yaml
spec:
  serviceAccountName: inference-worker
  volumes:
    - name: anthropic-token
      projected:
        sources:
          - serviceAccountToken:
              audience: https://api.anthropic.com
              expirationSeconds: 600
              path: token
  containers:
    - name: app
      image: your-registry/inference-worker:latest
      env:
        - name: ANTHROPIC_IDENTITY_TOKEN_FILE
          value: /var/run/secrets/anthropic.com/token
      volumeMounts:
        - name: anthropic-token
          mountPath: /var/run/secrets/anthropic.com
          readOnly: true
```